`get_text` and `get_screenshot` are the two extraction actions of the `interact` tool in the view-pdf skill, part of Anthropic's pdf-viewer plugin. `get_text` extracts text from page ranges, up to a maximum of 20 pages. The skill says to use it for reading content in order to decide what to annotate, and not for summarization. `get_screenshot` captures a page as an image so that annotations can be verified.